**Q: If zero data retention applies to a session on someone's machine, the Compliance API flags that with its own error, right?**

It doesn't. Zero data retention is one of the reasons a local session (a session that runs on a user's machine) cannot be read, but it has no dedicated message. When it is in effect for the session, both `GET /v1/compliance/apps/sessions/local/{session_id}` and `GET /v1/compliance/apps/sessions/local/{session_id}/messages` return a 404 `not_found_error` with this text:

```text
Local session not found.
```

A session that never existed produces exactly the same message. So do a session in an organization your key cannot read and a session whose activity has all aged past retention. The response alone won't show that zero data retention was the cause.